**Worked example: a two-person podcast layout with the Zoom Layers API**

The Layers API reference in the Zoom plugin's `zoom-apps-sdk` skill builds a podcast scene with the Zoom Apps SDK in two layers. The background comes first: it is painted on a canvas, read out with `getImageData()`, and passed to `zoomSdk.drawImage` at zIndex 0.

```javascript
const canvas = document.createElement('canvas');
canvas.width = 1280;
canvas.height = 720;
const ctx = canvas.getContext('2d');
// ... draw on canvas ...
const imageData = ctx.getImageData(0, 0, 1280, 720);

await zoomSdk.drawImage({ imageData, x: 0, y: 0, zIndex: 0 });

await zoomSdk.drawParticipant({
  participantUUID: hostUUID,
  x: 40, y: 100, width: 580, height: 500,
  zIndex: 1, cutout: 'person'
});

await zoomSdk.drawParticipant({
  participantUUID: guestUUID,
  x: 660, y: 100, width: 580, height: 500,
  zIndex: 1, cutout: 'person'
});
```

Host and guest sit side by side, each identified by `participantUUID`, and `cutout: 'person'` removes their backgrounds. They appear in front of the image because higher `zIndex` values render on top. Participants, images and webviews share one z-index space and can overlap; the reference layers background images at 0, participant videos at 1, and WebViews and interactive overlays at 2 or higher.

The choice of cutout sets a client requirement. By the reference's version history, all with SDK version 0.16, the core Layers API arrived in Zoom client 5.9.0, `"person"` in 5.9.3, `"rectangle"` in 5.11.0, and `"circle"`, `"square"` and `"verticalRectangle"` in 5.11.3.

One task remains for an app running this scene in Immersive Mode, the view that covers the whole meeting: when the Zoom meeting window is resized, the app must move and resize the participants and images itself. Camera Mode, with its fixed `renderTarget`, is exempt.